`managed_hooks_not_loaded` is a tag that the Claude Agent SDK for TypeScript puts on a `system/informational` warning. Version 0.3.329 added it. The warning is sent when hooks defined in managed settings fail to load, so an app that reads the session's messages can match on this tag to detect that failure.